**`Microsoft Foundry authentication failed` in Claude Code**

`Microsoft Foundry authentication failed` begins the error that Claude Code, from v2.1.273, shows when Microsoft Foundry returns either a 401 or a 403. It has two possible meanings: the Azure credential on the request was rejected, or the identity behind that credential doesn't have access to the Foundry resource. The hint in the middle varies with your setup. One form of the message reads:

```text
Microsoft Foundry authentication failed · refresh your Foundry credential (ANTHROPIC_FOUNDRY_AUTH_TOKEN, ANTHROPIC_FOUNDRY_API_KEY, Azure sign-in for Entra, or your proxy token) and retry · if credentials are current, check access to the Foundry resource · API Error: 401 ...
```